**Asking Claude Code to create, review, or fix ERP rules**

When someone working with a Tres Finance organization asks to create ERP rules, review them, or fix them, or makes the same request about accounting mappings, that request matches the stated trigger of one skill in the TRES Finance plugin for Claude Code. A user can also call it directly, because its front matter sets `user_invocable: true`. The skill is `tres-erp-rule-suggestions`.